A reading specialist supporting a seventh-grade history class finds that students stall on a handful of unfamiliar terms before they reach any analysis. He asks how many words to support and where the list should come from.

The social studies reference of Anthropic's `k12-lesson-differentiation` skill treats content vocabulary as the primary gate to a lesson's sources and tasks. It tells Claude to extract the 4–6 key terms from the lesson's own source material, and those terms become the word bank. The reference calls vocabulary "a prerequisite gate, not just a UDL feature," with UDL meaning Universal Design for Learning. That is why vocabulary appears under rule R3, on teaching up through prerequisites, even though rule R8 also requires it as a UDL default across all tiers.